# How to work through "Remote Control is disabled by your organization's policy"

Claude Code shows this error when a policy blocks Remote Control, the feature for continuing a local session from claude.ai/code or the Claude mobile app. Check the causes in this order.

1. **Look for `disableRemoteControl` in the error.** If it's there, delete the key from your settings files, or ask your administrator if it comes from managed settings. Neither your sign-in nor the organization toggle matters here.
2. **Check whether your plan is Pro, Max, or Ultra.** If so, an earlier Team or Enterprise login is still active, and that organization's policy is being applied. `/status` shows the plan and organization in use. Sign in again:

   ```bash
   claude auth logout
   claude auth login
   ```

3. **See whether the message omits the advice to contact your organization admin.** That points to the HIPAA configuration, under which Remote Control is off by default. Confirm with `/status`, looking for `HIPAA` on the `Organization configuration` line. An Owner can enable Remote Control once the unified HIPAA configuration is applied; restart Claude Code afterward.
4. **Ask whether it works for colleagues.** In an Enterprise organization using custom roles, you need both the cloud sessions permission and the **Claude Code remote control** permission. An Owner adds what's missing at **Organization settings > Roles** (claude.ai/admin-settings/roles).
5. **Have an Owner look for a Zero Data Retention banner** at claude.ai/admin-settings/claude-code. With that banner, Remote Control is unavailable to the organization and no Owner can enable it.
6. **Otherwise, it was never enabled.** Team and Enterprise plans start with Remote Control off. An Owner turns on the **Remote Control** toggle, a server-side organization setting, on that same admin page.